**Q: I've run legal ops for years, and our team lives in a contract system and an e-discovery tool. I assumed Claude's legal connectors only cover legal research. Is that so?**

No, the range is wider than research. Anthropic's Claude changelog says that more than 20 new MCP connectors link Claude to the software legal teams already rely on. It describes that software as running from contract lifecycle systems and research platforms to document management and e-discovery, so both kinds of tool you mention are among the categories it names.

A connector here is the link between Claude and a piece of legal software. The connectors form the lower layer of Claude's legal release, and 12 practice-area plugins are built on top of them.